**What permissions does automatic cert renewal need in the MCP tunnel Helm chart? Extra Anthropic credentials?**

No. The renewal job needs only the Kubernetes RBAC that the chart already grants. Renewal is a local operation: the job takes the certificate authority (CA) already stored in the tunnel's Secret and uses it to sign a fresh server certificate. It makes no API calls while doing so.

This applies to installs of Anthropic's chart with programmatic access, the mode in which the setup component authenticates through Workload Identity Federation, generates the CA and stores it in a Secret. Without programmatic access there is no renewal CronJob, and you sign the certificate by hand. In either mode, confirming that renewal finished is up to you. MCP tunnels on Claude Platform are in research preview.